**Showing readers where an answer came from**

Nadia runs a gardening help desk and built a chatbot on Claude, through Google Cloud's Vertex AI, that answers from her nursery's planting guides. Customers keep writing back to ask whether the watering advice really comes from the nursery. She has been pasting a line at the bottom of each answer saying "based on our guides," which convinces nobody.

Claude's citations feature fits this need. It lets an application show users exactly where Claude found its information inside the documents the developer supplied, which builds trust and transparency into the app. Nadia turns it on in each document block she sends, in Python, by adding two fields:

```python
"title": "planting-guide.pdf",
"citations": { "enabled": True }
```

Claude then tracks where it finds information, and her app can display the quoted passage, the document title and the pages beside each answer.